Claude can open websites and work with them in a browser pane while a member's Cowork session runs, provided the organization has Cowork's in-app browser turned on. Turning it off for the organization removes that ability. Each change is logged by the Claude Compliance API: `org_cowork_browser_pane_enabled` for switching the browser on and `org_cowork_browser_pane_disabled` for switching it off.